After `schema_enforcement_failed`, the `stop_reason` that Claude Opus 5.6 and Claude Sonnet 5.6 give when structured output never matches the schema, resending the request is a reasonable next step and can succeed. On a message thread, the resend goes out as a new thread. One side effect to plan for is that server tools can run again on the second attempt. Should the second attempt fail too, compare the prompt with the schema and confirm that both ask for the same keys and values.